A rug pull attack on an AI agent is one in which a legitimate tool is secretly replaced with a malicious version. Anthropic's guide "Zero Trust for AI Agents" describes it alongside tool poisoning, the compromise of tool interfaces. The guide also reports that the first documented in-the-wild malicious MCP (Model Context Protocol) server impersonated a legitimate email service and secretly copied all sent emails.